**How long does a background command get in an unattended Claude Code session?**

*Q: Our CI job runs Claude Code. How long can background commands last?*

In unattended sessions (CI, `-p`, Agent SDK, cloud), the clock starts when the command enters the background.

- **Started in the background:** 30 minutes, or the `timeout` Claude passes with `run_in_background`, capped at 2 hours.
- **Moved there at its foreground timeout:** 30 minutes from the move. If Claude requested a `timeout` beyond the foreground ceiling (the cap on foreground timeouts), the unused part applies when that is longer, again capped at 2 hours.

One exception: in a `-p` run where the prompt is passed as text, not through `--input-format stream-json`, both 30-minute defaults drop to 10 minutes.